# Code review: a launch script that breaks Claude Code's request headers

This script was assembled from a shared document, and Claude Code refuses to send requests after it runs.

```bash
export ANTHROPIC_CUSTOM_HEADERS="X-Team: platform
X-Project: “atlas”
X-Env: staging"
export CLAUDE_AGENT_SDK_CLIENT_APP=“report-builder”
claude
```

**Comment 1, the second custom header.** `ANTHROPIC_CUSTOM_HEADERS` holds header names and values that you choose. The quotes around `atlas` are curly quotes, which sit above `U+00FF` and can't travel in an HTTP header. Claude Code reports this as `Invalid ANTHROPIC_CUSTOM_HEADERS · Fix the environment variable`. The description won't print the name or the value. It counts the pair instead, with wording such as `distinct header 2 of 3 parsed from ANTHROPIC_CUSTOM_HEADERS`. The layout of one `Name: Value` pair per line is right, so keep it and rewrite the counted pair.

**Comment 2, the client app variable.** Claude Code copies `CLAUDE_AGENT_SDK_CLIENT_APP` into a request header, so its curly quotes are a problem too. Values of this kind produce `Invalid request header from the environment · Fix the environment variable`, and the description names the variable to fix.

**Requested change.** Re-set both variables and retype the characters around the reported position. Don't paste from the shared document a second time.

```bash
export ANTHROPIC_CUSTOM_HEADERS="X-Team: platform
X-Project: atlas
X-Env: staging"
export CLAUDE_AGENT_SDK_CLIENT_APP="report-builder"
claude
```

After relaunching, run `/status` at the Claude Code prompt to confirm which credential source is active.